Non-promptable offerings in Claude Platform's examples each carry one of four stated reasons. Promptable and non-promptable are the two classes for products built on Claude, and a product is classified by what its end customers can do. Product descriptions and expense categorization have fixed output. A meeting recap has limited instructions. A retail shopping assistant, travel search, and an airline support assistant have limited output. A fraud check has limited instructions and output. Each example is a typical version of its product, so a developer's own version might be classified differently.